In a big repository, Claude Code's default of checking out everything into each new git worktree costs startup time and disk space. Git sparse-checkout reduces both by writing just a chosen set of directories along with the root-level files. Claude Code exposes this as the `worktree.sparsePaths` setting. Write the entries relative to the repository root, for example `packages/api` for a package in a monorepo.